Nansen is a plugin in the Claude marketplace, listed at claude.com/marketplace/plugins/nansen. Its listing describes it as crypto and blockchain analytics for tokens, wallets and Smart Money, one of the groups of market participants whose activity Nansen reports on. The chains named in that description are Ethereum, Solana, Base and Hyperliquid, with more covered beyond those four. The listing has an "Add to Claude" button.